**Our Claude usage runs through a cloud provider, not api.anthropic.com. Can I still check how many tokens a prompt will use before I send it?**

Yes. Claude's Token Count API (Count tokens in a Message) counts the input tokens of a Message without creating it, and you can call it through Google Cloud (Anthropic managed), Microsoft Foundry and Google Cloud (Google managed). Each route has its own URL and authentication:

- Google Cloud (Anthropic managed): host `claude.googleapis.com`, with a bearer token from `gcloud auth application-default print-access-token`.
- Microsoft Foundry: host `$ANTHROPIC_FOUNDRY_RESOURCE.services.ai.azure.com`, with an `api-key` header.
- Google Cloud (Google managed): host `aiplatform.googleapis.com`, with the same kind of gcloud bearer token.

The API returns `input_tokens`, which is the total across the messages, system prompt and tools that you provide.